# How to display a `ResourceLink` in an MCP client

A `ResourceLink` is a content block in the Model Context Protocol (MCP) schema, version 2026-07-28, that points to a resource the server can read. These steps turn one into a row in a user interface.

1. **Know which fields to expect.** Only `type: "resource_link"`, `name` and `uri` are required. The fields `icons`, `title`, `description`, `mimeType`, `annotations`, `size` and `_meta` may all be absent. Every field other than `type` is inherited from `Resource`.

2. **Pick the label.** `title` is the human-readable text meant for UI and end-user contexts, whereas `name` is intended for programmatic or logical use. Show `title` when it exists and fall back to `name` when it does not. In TypeScript:

   ```typescript
   function labelFor(link: { name: string; title?: string }): string {
     return link.title ?? link.name;
   }
   ```

   Do not reuse this function unchanged for a `Tool`. For a tool with no `title`, `annotations.title` takes precedence over `name` if it is present.

3. **Render an icon.** The `icons` field is a set of sized icons. A client that supports rendering icons MUST handle at least `image/png` and `image/jpeg` (including `image/jpg`). It SHOULD also handle `image/svg+xml` and `image/webp`. SVG scales well but requires security precautions.

4. **Show the size.** When `size` is present, it is a byte count of the raw resource content, taken before base64 encoding or any tokenization. It is neither an encoded length nor a token count. Hosts can use it to display a file size and to estimate how much of the context window the resource would use.